**`connectors().rbac_roles().list()` (Anthropic Rust SDK, beta)**

`client.beta().organization().connectors().rbac_roles().list(RbacRoleListParams)` lists the RBAC (role-based access control) roles of one organization connector. This beta method in the Anthropic Rust SDK calls `GET /v1/organizations/connectors/{connector_id}/rbac_roles`, so the listing is scoped to the connector named in the path. Awaiting it returns `Page<BetaConnectorRbacRole>`, a page whose items are `BetaConnectorRbacRole` values.

```rust
// params: RbacRoleListParams; returns Page<BetaConnectorRbacRole>
client.beta().organization().connectors().rbac_roles().list(params).await
```